**Q: A colleague told me that an answer with one block for chat, one for email and one for files counts as a mistake under the enterprise-search plugin's instructions. True?**

Your colleague is right. The knowledge-synthesis skill in Anthropic's knowledge-work-plugins repository names listing results source by source as an anti-pattern, meaning something that Claude is told not to do. It illustrates the unwanted layout like this, where the `~~` names are placeholders for connected tools:

```
From ~~chat: ... From ~~email: ... From ~~cloud storage: ...
```

The matching instruction in the skill's "Do" list is "Group by topic, not by source". A chat thread and an email about the same decision belong together under that decision, with attribution still given for each claim.